Neither prompt text nor Claude's output text is stored by Anthropic when the Claude Messages API compares two requests to explain a prompt cache miss; only a short-lived fingerprint of hashes and token-count estimates is kept. The feature doing this comparison is cache diagnostics. Its zero data retention (ZDR) status is eligible (qualified), with restrictions for Covered Models, while its HIPAA status is not eligible.